**One user has a pile of `claude_chat_viewed` entries for a single chat, and another has barely any. Is the Compliance API Activity Feed double-counting?**

The feed is counting loads, not human views. A `claude_*_viewed` activity, such as `claude_chat_viewed`, `claude_file_viewed` or `claude_project_viewed`, is written each time a Claude app fetches that content from Anthropic's servers, and repeats aren't deduplicated. The web, desktop and mobile apps fetch at different moments, sometimes in the background. They can also display a cached copy with no load at all. Totals therefore differ by platform, and they don't map to the number of messages sent or screens viewed.